**Q: I assumed the Claude Agent SDK Simple Chat App's server would be on port 3000. Which port does it really use, and what is it built with?**

The port is 3001, not 3000. In the Simple Chat App demo from `anthropics/claude-agent-sdk-demos`, the backend runs on http://localhost:3001, and it is built with Express + WebSocket.

You don't start this server separately. Running `npm run dev` brings up the backend along with the frontend. Keep the two addresses apart: http://localhost:3001 belongs to the Express + WebSocket backend, while the Vite + React frontend is served on http://localhost:5173, which is the one you open in your browser.